**First week with Managed Agents. Where in the update payload do the permission policy and the on/off switches for web tools go?**

Both go in the toolset entry of the `tools` array. `default_config` holds the permission policy, and `configs` holds per-tool settings by name. This Python call to Claude Managed Agents sets the `auto` policy and disables `web_fetch` and `web_search`:

```python
client.beta.sessions.update(
    session.id,
    agent={
        "tools": [
            {
                "type": "agent_toolset_20260401",
                "default_config": {"permission_policy": {"type": "auto"}},
                "configs": [
                    {"name": "web_fetch", "enabled": False},
                    {"name": "web_search", "enabled": False},
                ],
            },
        ],
    },
)
```

The session must be `idle`. Because the array replaces the existing one in full, add every other tool that the session should keep, with each custom tool's `permission_policy`.